**Context and constraints when briefing Claude Fable 5 in Claude Cowork**

Claude Cowork is Anthropic's agentic AI system for knowledge work. In "Working with Claude Fable 5 in Claude Cowork" (July 16, 2026), Josefina Albert of Anthropic's Education team compares briefing the Claude Fable 5 model to briefing a colleague on a report. A colleague is told who the report is for, when it is needed and what it has to accomplish, and is then trusted to decide well. A list of rules is not the usual handover.

Constraints keep their place. "Keep it under two pages and use plain language" is a fine instruction, but a constraint only says what not to do. Context explains what the work is for, which lets Claude choose correctly in situations that the constraints never anticipated.

Anthropic describes two uses of context during a long task. When a question or decision point arises, Claude Fable 5 searches the shared context for the answer. It also checks its own work against that context, so a concrete benchmark helps: given an early draft of a report and the final version, Claude infers the user's standards from what changed.

Connected tools extend this context. Anthropic suggests starting with the ones used daily, such as email, calendar, documents or team chat, because each connection widens what Claude can do without anything being copied in. Claude Fable 5, Anthropic says, notices when an answer sits in a calendar or chat thread and fetches it without being pointed there.

Context has a cost. Claude reads the whole conversation again with every new message, so a long conversation may use more of a user's usage, and new tasks are better started in a fresh one. Scheduled tasks count toward the limit too, so users should check them occasionally and turn off unneeded ones.